Before the marketing team at a furniture retailer adds a new tool, its operations manager asks one question: who built it, and has anyone checked that they are who they say they are? This week the team wants a way to work on its Facebook and Instagram ads in Claude.

The tool in question is Meta Ads by Markifact, a plugin in the Claude marketplace made by Markifact. Its listing shows a field called the developer tier, and the tier for this plugin is Verified. The marketplace explains the label this way: "Verified plugins come from developers whose identity Anthropic has verified." The manager can therefore record that Anthropic has verified the identity of this plugin's developer. The explanation beside the label concerns developer identity, and the listing offers a "Learn more" pointer next to it.